# Acceptance Criteria for a Script That Enforces `always_ask`

**Purpose:** automate switching existing agents to required human approval in Claude Managed Agents (beta) on Amazon Bedrock. The target policy, `{"type": "always_ask"}`, makes each tool call wait for approval. "Entry" means an item in a toolset's `configs` (C#, Go: `Configs`).

The script passes review when all of the following hold.

1. **It reads before it writes.** The first update sets `always_ask` on the toolset and on each entry showing another policy.
2. **It verifies.** It reads the agent back and updates any entry that still shows another policy.
3. **It preserves `tools`.** Both updates resend everything in `tools` (C#, Go: `Tools`) that should stay. Losing an entry that disables a tool can enable that tool.
4. **It validates MCP names against the AgentCore Gateway's tool list.** An entry applies only with the tool's exact name. A readback can't serve as this check, because an unmatched name causes no error and still shows, while the tool follows `default_config` (Java, PHP: `defaultConfig`; C#, Go: `DefaultConfig`). The check reruns whenever the gateway's targets or tools change.
5. **It updates each coordinator that lists the agent** to name the new version. The request contains the coordinator's full list of agents, since an update replaces that list.
6. **It leaves other agents' versions alone.** Every other entry in that list keeps its `version` (C#, Go: `Version`). One sent without a version jumps to that agent's latest version.
7. **It flags session-starting code** that names an older agent version or overrides the agent's tools.
8. **It finishes with sessions.** Existing sessions never receive the update, so the script archives each session of the agent or of a coordinator listing it and starts a new one.